Seven tools are listed for a Claude marketplace connector built for private investment workflows. Five of them are `top-exposures`, `run-query`, `entity-search`, `commitment-history` and `investment-metrics`. The remaining two, `query-help-center-documentation` and `get-help-center-article`, carry the help center in their names. Together these make up the tool list of the Chronograph MCP server, which lets users interact with their Chronograph data in Claude.